Nadia's team at a biotech company reports an odd pattern. Claude for Intune, the managed version of Claude for iOS for Enterprise organizations that use Microsoft Intune, works from home. At the office, or with the company VPN on, it signs people out right after they sign in and shows "Couldn't sign in with Microsoft. Something went wrong."

When the sign-outs occur only on the company network or VPN, the network is the place to look. Nadia asks the network administrators to verify two things. First, the network must allow Microsoft Intune's endpoints. Second, it must not inspect the TLS traffic, meaning the encrypted connections, to those endpoints. If employees are still signed out after that, she can contact Anthropic support with an affected employee's email address, the time of the attempt with time zone, and the app version.